**What Claude Opus 4.8 has in common with Claude Opus 5**

Claude Opus 4.8 and Claude Opus 5 accept the same three request options: `thinking: {type: "disabled"}`, forced tool choice and the `computer_20251124` computer use tool. Each returns the text between tool calls as `text` blocks, and each is available under legacy zero data retention (Legacy ZDR) arrangements. These shared traits explain why the steps for migrating from Claude Opus 5 to Claude Fable 5.2 also apply to code running on Claude Opus 4.8.